**New to the Agent SDK. What do I install and import to follow the vulnerability detection notebook?**

The April 2026 Claude Cookbook notebook uses the Python Claude Agent SDK. One command installs it together with `python-dotenv`:

```
pip install -U claude-agent-sdk python-dotenv
```

The package name has hyphens, while the module you import has underscores, `claude_agent_sdk`. The notebook pulls eight names from it:

```python
from claude_agent_sdk import (
    AssistantMessage,
    ClaudeAgentOptions,
    ClaudeSDKClient,
    Message,
    ResultMessage,
    TextBlock,
    ToolUseBlock,
    query,
)
```

`query` and `ClaudeSDKClient` run the agents, `ClaudeAgentOptions` configures them, and the message and block types are used when reading the stream of messages that comes back.